Missing outputs for the later entries of a long folding job, together with a CUDA error reading "illegal memory access" or "unspecified launch failure", match a failure observed in long-running `fast`-mode processes of the accelerated ESMFold2 build. No documented cause exists. The process exits visibly, so the unfinished inputs can be identified and run again. Two preventive options appear in the troubleshooting table of Binder Gauntlet, the binder-design guide in anthropics/life-sciences: giving each process fewer inputs to fold, or setting `EF2_GRAPH_CAPTURE=0` and accepting slower runs.